# Design note: interface surfaces for Claude Code mods

This note maps the interface features that Claude Code 2.1.333 (November 30, 2026) added for mods, the plugin extensions that use the `$` API. A render site is a named place where a mod can draw.

**Fixed places.** The `Ask` render site lets a mod explain a tool's permission prompt by drawing above it. The `Placeholder` site sets the dim example line of the empty prompt, and the "Example prompts" switch in `/plugin` turns the "Try …" examples off. `CommandRow` draws a command's label in the slash menu.

**Shared components.** With `$.ui.render`, one mod draws a component that other mods can wrap, restyle or replace.

**Session rows.** Rows appended through `$.session.append` gained `name` and `data`, and `$.session.messages({ name })` reads them back. Content is optional on a named row. The terminal raises `ui.render` at the row's name, and where no mod draws the row it falls back to one dim line of the row's text.

**Notifications and panes.** `$.ui.toast` gained `place`, `key` and `priority`, which let a mod keep, replace and remove one line on the notification bar. `$.ui.open` gained `wait`: the call resolves when the pane closes, with the `value` passed to `$.ui.close`.

**Keyboard.** The `ui.key` event applies in the terminal. A hook that names it sees keys pressed at the prompt, in a pane or above the prompt, and can pass a key on, take it, or swap it for an editing or moving action.